A support technician is cleaning a developer's workstation. She has cleared every project's Claude Code data, and the developer mentions that months ago he ran `/heapdump` on the machine. She wonders whether that left anything behind.

It likely did. Claude Code's `/heapdump` command writes `.heapsnapshot` files, and a heap snapshot can contain the full conversation along with any credentials the process held. Neither cleanup mechanism reaches these files. The retention sweep, which removes data older than `cleanupPeriodDays`, doesn't touch them, and `claude purge`, which deletes a project's stored state, doesn't either.

The technician has to find the `.heapsnapshot` files and delete them manually. This step applies whenever anyone has run `/heapdump` on the machine, so it belongs in her checklist next to the purge.